Marta is writing the function that sends text to Claude in a question-answering tool for a company report. Retrieval works, so she has a question and a matching passage in hand, and she wants to see a finished prompt before writing her template.

This is the prompt-building step of retrieval-augmented generation (RAG), where the question and the most relevant chunk of a document go to Claude together. The Claude Academy course on Claude with Google Cloud's Vertex AI gives this pattern:

```
Answer the user's question about the financial document.

<user_question>
How many bugs did engineers fix this year?
</user_question>

<report>
## Section 2: Software Engineering
This division dedicated significant effort to studying various infection vectors in our distributed systems
</report>
```

The `<report>` tags hold the retrieved chunk, both its heading and its text. In Marta's template, the question and the chunk are the parts that get filled in.